Expert business guidance has traditionally been within reach only of large enterprises. Opening that kind of consulting to millions of merchant partners, from established businesses to everyday entrepreneurs, is the purpose of the Merchant AI Assistant run by Grab. The Assistant is powered by Claude. Anthropic documents it in a Claude Platform customer case study, which calls Grab the leading super-app in Southeast Asia.